An action item from a previous client meeting isn't shown as complete in the review prep document until the customer relationship management (CRM) system confirms it; short of that, its status is "unknown — pending CRM". Each item also shows whether the advisor or the client is the assignee. Notable correspondence sits beside these items, and so do, where a custodian is connected, its alerts that are urgent or need a reply, identified by masked account number. Anthropic's Claude for Financial Advisors plugin groups all of this under "Since We Last Met" in its `/pre-meeting` template.